Continuing a January 2025 usage query from where the first response stopped means sending the same date range and the same limit again, plus a token. Below, the first call returns `"has_more": true` and `"next_page": "page_xyz..."`, and the second call hands that token back through the `page` parameter of the legacy Usage and Cost API, which is supported for Claude Console organizations and needs Admin API credentials.

```bash
# First request
curl "https://api.anthropic.com/v1/organizations/usage_report/messages?\
starting_at=2025-01-01T00:00:00Z&\
ending_at=2025-01-31T00:00:00Z&\
limit=7" \
  -H "anthropic-version: 2026-10-21" \
  -H "x-api-key: $ANTHROPIC_ADMIN_KEY"

# Next request
curl "https://api.anthropic.com/v1/organizations/usage_report/messages?\
starting_at=2025-01-01T00:00:00Z&\
ending_at=2025-01-31T00:00:00Z&\
limit=7&\
page=page_xyz..." \
  -H "anthropic-version: 2026-10-21" \
  -H "x-api-key: $ANTHROPIC_ADMIN_KEY"
```